**Q: Been calling `/v1/messages` for ages, never touched advisors. What goes in the request, and can I tune it?**

On Claude's Messages API, the advisor is switched on as a tool. Add an entry of type `advisor_20260301` to the request's `tools`, and name the advisor in the `model` field inside that tool definition. The top-level `model` remains the executor, the model that does the task and consults the advisor mid-generation. The feature is in beta and needs the `advisor-tool-2026-03-01` beta header.

As for tuning, this tool takes `max_uses`, `max_tokens` and caching options. The executor and advisor must also be a valid pair, such as `claude-haiku-5-5` advised by `claude-opus-5-5`; an invalid combination returns a `400 invalid_request_error` naming the pair.